**Returning to an idle code execution sandbox**

A user who leaves a conversation for an hour, or for a week, can still pick up the same sandbox from the Claude API code execution tool. Any request carrying the container's ID in the `container` parameter brings it back, provided it arrives within 30 days of when the container was created. That window is counted from creation, and the container expires at its end. The idle state that such a request restores from is the checkpoint, taken once the container has been inactive for about 5 minutes.